A backend developer named Tomás is writing a helper that looks up a coworker in his company's Anthropic organization. His draft appends the person's identifier after a question mark, as a query string, because that is how his team's internal services work. Before testing, he wants to confirm where the identifier belongs.

For the Claude API's Get User endpoint, part of the beta organization API, the identifier goes inside the URL path. The route is `GET /v1/organizations/users/{user_id}`, and its one path parameter is `user_id`, a string that holds the ID of the User to retrieve. A path parameter is a value that replaces the placeholder in braces.

With the example ID from the API reference, the full address becomes:

```
https://api.anthropic.com/v1/organizations/users/user_01WxYzAbCdEfGhJkMnPqRsTu
```

Tomás types the helper's argument as a string and inserts it as the last segment of the path.